`user.tool_confirmation` is the event that answers a Claude Managed Agents tool call paused by the `always_ask` or `auto` permission policy. Its `tool_use_id` must be the event ID, beginning `sevt_`, of the `agent.tool_use`, `agent.mcp_tool_use` or `agent.custom_tool_use` event that triggered the pause. A `toolu_` ID is the wrong value. One `events` request can hold several confirmations.

```json
{ "type": "user.tool_confirmation", "tool_use_id": "sevt_abc123", "result": "allow" }
```